# From single-player to multiplayer AI: the Claude Academy collection on human-agent teams

A human-agent team is a team in which people and AI agents work together as one unit. Claude Academy covers the subject in a collection titled "Building effective human-agent teams". The collection has three aims. It teaches how such teams work, it passes on what companies already running them have learned, and it shows how to begin, either with Claude Tag or by building an agent of one's own.

A recurring idea in the collection is the move from single-player to multiplayer AI, and two of its resources address that move directly. The first, "Building effective human-agent teams (beta)", shares its name with the collection and carries a beta label. It looks at the benefits of going multiplayer and at how to get a team ready for the change. The second, "Lessons from Anthropic on building effective human-agent teams", describes how work with AI is making that transition and takes its examples from teams inside Anthropic.

Slack supplies a second company's perspective. "Turning conversation into knowledge: how Slack builds human-agent teams" is a conversation with Jaime DeLanghe, Slack's Chief Product Officer.

The three resources suit different questions. Someone asking why a team should move to multiplayer AI, and how to prepare it, wants the beta resource. Someone asking what the shift looks like in practice has two company accounts to choose from: Anthropic's examples from its own teams, and the conversation with DeLanghe about how Slack builds human-agent teams.